**I'm nervous about letting an AI near my subscriber list. Once I connect Migma to Claude, it can fire off a campaign on its own, can't it?**

No. Migma's listing on the Claude marketplace is explicit: "Nothing goes out until you say yes." Before a send, you review five things: the audience, the recipient count, the sender, the subject and the final preview of the email. After that review, the email marketing plugin gives you two routes. You can send from Migma itself, or you can push the finished emails straight to Klaviyo, Mailchimp or HubSpot.